**Where extracted page images end up (TypeScript Agent SDK)**

Page images that the `Read` tool extracts travel as image blocks inside the `tool_result` content. They are not kept on the `tool_use_result` that gets emitted, which is why the `pages` key, an in-process-only field, is missing from it. The document page number at which extraction began is given by `firstPage`. Both keys sit at the top level of the `"parts"` variant of `FileReadOutput` in the TypeScript Agent SDK, beside `file`.

```typescript
import type { FileReadOutput } from "@anthropic-ai/claude-agent-sdk/sdk-tools";

function startPage(out: FileReadOutput) {
  return out.type === "parts" ? out.firstPage : undefined;
}
```